**Q: Our teams are split across a few ticket trackers, and we also use Confluence. I found instructions for Jira in Claude Tag, but am I missing a separate Confluence one? And what about the other trackers?**

You aren't missing anything. Jira and Confluence share one Claude Tag guide, called Connect Jira and Confluence, and it's listed under issue tracking. The other issue tracking services with guides are Linear and Asana, each with a guide of its own. All three guides explain how to create the credential as a dedicated identity, what to paste into the connect form, and which **Allowed websites** value (the URL to allow) to use. Connect a dedicated account for Claude in each service, since anyone in a channel where the connector applies can use it through Claude.